**Q: My manager forwarded me Anthropic's "Claude for the financial industry" guide. What will I find in it?**

Its foreword promises three things. The guide walks through each Claude product, offers customer examples from across the financial industry, and gives tips on how to roll out Claude inside your firm. The products that the foreword names are Claude, Claude Cowork, Claude Code, Claude for Microsoft 365, the Claude Platform, and Claude Managed Agents. Before getting to them, the foreword sets the context with figures from a 2026 NVIDIA survey on generative and agentic AI adoption among financial services firms.